Dele, a business development rep, learns that a buyer who backed his product has joined a firm he has never heard of. Before writing to her, he needs to know whether a colleague already works that firm and what kind of business it is. The watchlist skill in the partner-built Common Room plugin (anthropics/knowledge-work-plugins) checks a moved champion's new company in one of two ways. If the company is already in Common Room, the skill looks at its owner, segments, customer status and any open opportunity. If it is not, the skill finds it in Common Room's Prospector data: it queries `ProspectorCompany` with `groupWebsite` `eq` the domain taken from the contact's `currentCompany`, and requests `description`, `employees`, `revenueRange`, `subIndustry`, `technologies` and `location`. Either path gives Dele the facts that the skill then uses to rate fit.